The `bash` tool of the `agent_toolset_20260401` toolset, in Anthropic's beta Managed Agents API, accepts an input payload with three fields: `command`, `restart` and `timeout_ms`. All three are optional. A normal invocation supplies `command`, a string holding the shell command to execute, and that field is omitted only when `restart` is true. The payload's type is `BetaManagedAgentsAgentToolset20260401BashInput`.

```json
{
  "command": "ls"
}
```